Each Monday, an operations lead at a retail group wants to see everything waiting for review across the several organizations her team looks after. On her first attempt the results included matters that had already been settled, and she wondered whether something was wrong.

Nothing was wrong. She was calling List Review Cases in the beta Compliance API on the Claude platform:

```
GET /v1/compliance/review/cases
```

This endpoint lists the review cases of every organization that the API key can reach, so one call covers all of those organizations together. The newest cases come first by default. Both open and closed cases are returned unless `status` is set, which explains the settled matters in her results. To narrow the list she sets `status` on the request; when she leaves it unset, she gets open and closed cases mixed together.